To log whether each Claude API reply was produced in fast mode (faster output at a premium price) or at normal speed, look next to the token counts. The response's `usage` object carries a `speed` field alongside `input_tokens` and `output_tokens`, and its value is either `"fast"` or `"standard"`. A raw response that ran in fast mode contains this:

```json
"usage": {
  "input_tokens": 8,
  "output_tokens": 12,
  "speed": "fast"
}
```

In Python, after `client.messages.create(model="claude-opus-5-5", max_tokens=1024, speed="fast", messages=[...])`, the same value is read as `response.usage.speed`.